# How to get a first organization webhooks request to succeed

A list request makes a good first test of organization webhooks, the Claude API beta for receiving events about your organization. This Python SDK example reads an Admin API key from `ANTHROPIC_API_KEY`:

```python
client = anthropic.Anthropic()

endpoints = client.beta.organization.webhooks.list()

for endpoint in endpoints:
    print(f"{endpoint.id}: {endpoint.url} ({endpoint.state})")
```

If the request fails, work through these checks.

1. **Send the beta header.** Omitting `anthropic-beta: webhooks-2026-10-07` yields a `404`. The SDK and the CLI add it for you, so this check mainly concerns hand-written HTTP calls.
2. **Use an accepted kind of credential.** The options are an Admin API key, an access token with the `org:admin` scope, or a personal or service account key scoped to the organization. A kind that these requests don't accept also produces a `404`.
3. **Confirm the organization has the feature.** You get a `404` when Anthropic hasn't turned organization webhooks on for you, and also when the organization has HIPAA readiness enabled, because such organizations can't use them.
4. **Read any `403` message.** It means the account's role lacks a permission, and it names that permission. For credentials governed by an organization role, listing and getting need `developer` or `admin`, and changes need `admin`.
5. **Check for a default workspace.** An organization without one receives a `400`.

Once listing works, move on to create and get requests, which add their own failure cases. A create with no event types, or a `url` that breaks the endpoint URL rules, returns a `400` whose message explains the problem. A `webhook_endpoint_id` that matches no endpoint in your organization returns a `404`.